**No sessions since the retirement date**

An hourly triage agent in Claude Managed Agents (beta) shows one failed run just after its Claude model was retired, and no sessions at all since then. This pattern is expected: the first run after retirement fails, and no further sessions are started. Update the agent to a supported model, then move the thing that launches those runs to the agent's new version. That launcher is the scheduled deployment.